The breakdown-diagnosis skill in the Claude for Manufacturing plugin regards a run without sensor data as the normal run, not a degraded one, stating that most assets are not instrumented. In that case Claude is told to proceed on maintenance history, close-out notes, photos and the manual, and to say clearly that sensor evidence was unavailable. If a sensor export exists but does not cover the failure window, the instruction is to say so and not to reason from adjacent data.